**Q: Why is `num_added_hosts` empty on this environment update when `current_num_allowed_hosts` has a number?**

A: That pattern fits a change where the earlier networking mode had no host allowlist. In the Claude Compliance API (`GET /v1/compliance/activities`), the `network` entry of an `environment_updated` activity describes the allowlist with four counts, and they follow two different rules.

`previous_num_allowed_hosts` and `current_num_allowed_hosts` each depend on one side of the change: a field is unset when that side's networking mode carries no allowlist. `num_added_hosts` and `num_removed_hosts` depend on both sides, and they are unset when either side carried no allowlist. So when only the new mode has an allowlist, `previous_num_allowed_hosts` and the added and removed counts are left unset.